The `parent_thread_id` field is empty on exactly one entry of a Claude Managed Agents (beta) thread list: the primary thread. Any other entry is a child thread. Empty means `null`, which appears as `None` in Python and Rust, `nil` in Ruby, `Optional.empty()` in Java and `""` in Go. The field's name varies by SDK as well: `parentThreadId` in Java, `parentThreadID` in PHP, and `ParentThreadID` in C# and Go.